**Why does "Who can link" say Test users only again? Our Linked billing app has been Active for months, and all I did was upload a new logo.**

A logo change on a live Linked billing app (Claude Platform OAuth, in beta) goes to Anthropic for review, as do changes to the name, homepage, or redirect URIs. From the moment you send it, **Who can link** returns to **Test users only**. The Console also brings back the **Test users** list with the people who were on it before, and you can add or remove people. Once Anthropic approves the change, the app is live again: any eligible customer can link, the list is hidden, and the testing rules for spend caps stop. Organizations with invoiced billing skip this, because their changes aren't reviewed.